**`conversation_id` is exported in both content modes**

`conversation_id`, the Anthropic SDK's OpenTelemetry option for linking calls into one conversation, is exported whichever content mode is active. It goes out in `metadata_only`, the default, and also in `content`, the mode that includes prompts and responses in spans. For that reason, the ID must not contain personal data or secrets. An identifier such as `conv_42` shows the kind of value to use.